A sub-agent searching the trial registry does not have to compose its own requests. Each query already specifies a condition or intervention, a status, a phase, a `study_type` and an `advanced_query` in the registry's `AREA[...]` syntax under `params`, and it comes with an `api_url` prepared in advance. The queries are listed per group in `registry/queries.json`, which the Clinical Trial Forecast skill (anthropics/life-sciences) uses in its search step, only when the run has an outside registry route.